**Briefing: risks a business owner won't see in a connector**

*Subject:* `gotchas.md`, a reference file of the build-connector skill, which belongs to Anthropic's Small Business plugin in the GitHub repository anthropics/knowledge-work-plugins.

*Purpose of the file:* It lists failure modes that Claude should avoid when connecting an owner's tools. Anthropic's text notes that several of them are security issues and that the owner will not be thinking about any of them. This briefing covers two areas where a problem stays out of the owner's view.

*Where credentials end up.* The file gives one destination for a credential of any type: the platform's own credential storage. Three places are named as off limits, namely a file, a prompt and a URL.

*How a connector can fail unseen.* A connector, the link between Claude and a business system, can stop working and give no sign of it. The file calls this silent failure, and its consequence is confidently wrong output. In the file's illustration, the morning brief shows no open work orders and the owner believes it.

*What the owner needs to be taught.* When Claude explains the ways a custom connector can break, the file treats one piece of that explanation as mattering most, the piece that helps the owner recognize a failure. Its example sentence, written for a ServiceTrade connection, is: "If work orders ever show as zero and that seems wrong, it's probably this, not your data." An owner who has heard that sentence can read an unexpected zero as a probable connector problem and avoid trusting a wrong answer.